After finishing an upgrade to Claude API version `2026-10-21`, the team behind a warehouse shift-handover tool learns that the company is consolidating on Google Cloud. The lead developer wonders whether the move means undoing the upgrade, and whether the answer depends on who manages the offering.

No rollback is needed. Version `2026-10-21` was made available on Claude Models on Google Cloud (Anthropic managed) and on Claude Models on Google Cloud (Google managed), so either choice supports it. The same version was also made available on the Claude API, Claude Platform on AWS and Microsoft Foundry.

Amazon Bedrock is the one platform where the model matters. There, `2026-10-21` is available only for Claude 4.7 and later models. Had the company chosen Bedrock with an earlier Claude model, the guidance for such models would apply: keep the API version already in use.